**Q: We use Jason AI SDR and I review its drafts constantly. What can I actually do with it through Claude?**

Reply.io MCP for Claude, the marketplace plugin that connects your Reply.io account to Claude, supports working with Jason AI SDR in two ways. First, you can act on its drafts: approve a draft, reject it, or regenerate it. Second, you can manage playbooks, offers and knowledge bases. So your draft review can happen in a Claude conversation, with three possible outcomes for each draft, and you do not need to open the Reply.io dashboard to do it.